Authentication, scopes and endpoints can all end up mismatched in a Zoom Team Chat integration when the integration type was chosen wrongly at the start. The type is therefore settled before anything else: either a user type on the Team Chat API or a bot type on the Chatbot API. This ordering is Step 1 of the Team Chat get-started guide in the Zoom plugin for Claude, found under `partner-built/zoom-plugin` in Anthropic's knowledge-work-plugins repository on GitHub.